The Claude 4 Invite Contest handled winners who already subscribed to Claude's Max plan with a coupon: $100 off, applied for four months, beginning in the month after the current month. The result depended on the usage level. Max 5x users received four months of the Max plan completely free. Max 20x users got the same $100 discount and still paid $100 per month if they wanted to remain at the 20x usage level.